Asking a Claude model to watch a count gives no guarantee that the task ends. When a call to the Claude API stalls, a token allowance, a final-call warning or a running clock can't terminate anything, because no enforcement stands behind them. These are signals: the task budget, the last-call message and the elapsed time. Each is best backed by a stop enforced outside the model, which means `max_tokens` (by the API), a cap on calls or a task timeout (both by the code).